An agent can act on guidance that your application never gets to see. In Claude Managed Agents (beta; advisors are unavailable on Amazon Bedrock), some advisor models deliver their full advice to the agent server-side and give clients a placeholder on all surfaces. Write the event handler for both outcomes, because a model may switch policy while the API stays the same. The placeholder travels in one direction only; including it in an event you send returns a 400 validation error. Readable advice comes in `text` blocks, and the placeholder is the `redacted` block.